Kwame, a logistics analyst, works on a Windows laptop. A Mac-using colleague sent him a Claude Code subagent for database reports along with a Bash script that screens its commands, and the setup notes mention `chmod +x`, which is the step for macOS and Linux.

On Windows, a Claude Code subagent's hook validation script is written in PowerShell, and `shell: powershell` is added to the hook entry. The hook here is a `PreToolUse` hook, which runs the script before a tool call. Its entry is the item in the subagent's frontmatter that holds `type: command` and `command`.

Kwame rewrites the logic in PowerShell: read the JSON hook input from stdin, check the command, and exit with code 2 plus a stderr message to block it. He points `command` at the new script's path and adds `shell: powershell` to that entry.